`POST /v1/organizations/api_keys/{api_key_id}/enable` is the Admin API request that enables an API key in a Claude Console organization. It is a sensitive action, one of the requests that change who has access, and should be sent with an access token that has the `org:admin` scope. A second route has the same classification: `POST /v1/organizations/api_keys/{api_key_id}` when it sends `"status": "active"`.